Dana, an employment lawyer, installed a plugin on a colleague's suggestion and is unsure it suits her work. She handles hiring disputes, and she has never filed a trademark.

The setup interview of `ip-legal`, run by its cold-start-interview skill in the anthropics/claude-for-legal repository, states the plugin's audience in its short opening preamble: "`ip-legal` is for people who manage trademarks, copyrights, patents, trade secrets, and open source obligations — clearance, enforcement, portfolio tracking, and IP clauses in agreements."

Hiring disputes do not appear in that list. For users in Dana's position, the same preamble asks "Not your area?" and points to another command:

```
/legal-builder-hub:related-skills-surfacer
```

Her colleague, who tracks a trademark portfolio and reviews IP clauses in agreements, fits the description and can carry on with the interview.